Dmitri runs a small hosting company and wants `/usage` in his billing repository to walk through customers' monthly bandwidth reports. Claude Code already has a built-in command called `/usage`, and he doesn't want to lose access to it.

A skill fits here: a folder holding a `SKILL.md` file of instructions, invoked as `/skill-name`. In a local terminal session of Claude Code, an enterprise, personal, or project skill can replace a built-in command of the same name. It does not replace that command's aliases.

He saves his instructions as `.claude/skills/usage/SKILL.md` in the repository, and the two names then split:

```text
/usage    runs the project skill
/cost     still runs the built-in command
```

Because `/cost` is a built-in alias of the original `/usage` command, Dmitri types it whenever he wants the built-in behavior.